**Summing tokens on root spans versus selected spans**

*Can't I just total `gen_ai.usage.input_tokens` over everything in a Claude trace? OpenTelemetry metrics are usually additive.*

Not here. A single Claude API request can carry its token usage on several spans, so a blanket sum counts the same tokens repeatedly. Add up `gen_ai.usage.input_tokens` and `gen_ai.usage.output_tokens` on these spans alone:

- `anthropic.model_request`, from the API
- `anthropic.compaction`, from the API
- `anthropic.session.outcome_evaluation`, from the API
- `anthropic.messages.create` with the kind `CLIENT`, from the Anthropic SDK, only when the request has no API spans

The condition on the last item matters when you run SDK tracing and API tracing together. If a request has API spans, take its tokens from those and skip its client span.